Each morning a graduate student reopens yesterday's long conversation about her simulation code. Her project runs setup scripts whenever a session begins, and she used to wait for them before seeing anything.

Those scripts are SessionStart hooks in Claude Code, Anthropic's terminal coding tool. Version 2.1.268 improved `--continue` and `--resume`, the flags for returning to an earlier conversation. The conversation appears immediately instead of waiting for SessionStart hooks, and the first message no longer re-reads the whole transcript.

She keeps using the same commands:

```bash
claude --continue
claude --resume
```

On 2.1.268 or later, her earlier exchange is on screen right away, and her first new question skips the full re-read of the transcript.